**Q: What exactly goes in the `tools` array to turn on web search for Claude? I can't work out the `type` string.**

A minimal entry has two keys: `type` set to `"web_search_20260209"` and `name` set to `"web_search"`. It carries neither a `description` nor an `input_schema`, unlike the definition of a function you write yourself. Here it is in the Anthropic Python SDK, sent to `claude-opus-5-6` with `max_tokens=4096`:

```python
import anthropic

client = anthropic.Anthropic()
response = client.messages.create(
    model="claude-opus-5-6",
    max_tokens=4096,
    tools=[{"type": "web_search_20260209", "name": "web_search"}],
    messages=[{"role": "user", "content": "What is the latest on the Mars rover?"}],
)
print(response.content)
```

Web search is a server tool, so Anthropic runs the search on its infrastructure and the cited results come back in that response.